**I'd love my avatar to start in the kitchen and finish outside in a different jacket. What am I actually allowed to change from one segment to the next in QuickDesign?**

Only three things may change: the angle, the framing and the facial expression. The QuickDesign UGC video pipeline says not to change wardrobe, setting or lighting between segments, because anything beyond those three breaks visual continuity. A new location and a new jacket both fall on the wrong side of that rule. The pipeline reinforces it in its prompts. Edits of the reference image with nano-banana-2 pin identity with "Same person, same outfit, same setting, same lighting, same props." Seedance 2.0 segment prompts open with `@Image1 in the same exact setting throughout.`, where `@Image1` is the reference image.